Scientists got a new research app from Anthropic on June 30, 2026, the date of a changelog entry declaring that a "workbench for scientists" had entered beta. Its stated purpose is to gather researchers' most-used tools, create artifacts that can be audited, and run jobs on compute the user already has. The app is called Claude Science.